`parallel-data-enrichment` is the bulk data enrichment skill in the Parallel plugin for Claude. Enrichment here means adding web-sourced fields to an existing list of companies, people or products, and the examples given are CEO names, funding and contact info. The skill is used on CSV files or on inline data, and it supports multi-turn use.